In-app Google sign-in, configured with the `inferenceVertexOAuth*` keys, lets people using Claude Desktop on 3P authenticate to Google Cloud's Agent Platform (formerly Vertex AI) with their own Google account, directly inside the app. It is the approach for organizations whose users have Google Workspace or Cloud Identity accounts. Devices need no prerequisite, and Cloud Audit Logs record a per-user identity. A Google Cloud session length of a few hours or less makes users sign in again whenever the stored refresh token expires.